An agency whose network inspects TLS may present a gateway certificate from an issuer that the Claude Code command-line tool does not trust, which stops sign-in to Claude for Government (early access). The issuer's root certificate has two correct homes: the certificate store on the device, or a bundle named by `NODE_EXTRA_CA_CERTS` in the `env` block of the managed settings. Claude Code must be restarted afterward. The location recommended in the error text should not be used. That error reads `Could not verify the gateway's TLS certificate`.